Looking at a list of past versions of a customer-support playbook, Chloe can't tell which one is live. She searches for a "latest" marker on each entry and finds none.

No such marker exists: memory versions have no flag that marks the latest one. The answer is on the memory itself. In the Anthropic Terraform provider, the `anthropic_beta_bedrock_memory` resource, a text document at a path inside a memory store, has a read-only `memory_version_id` attribute. It is the ID of the memory version that holds the memory's current content, in the form `memver_...`. Chloe compares each version's ID with this field, and the version whose ID matches is the one holding the playbook's current text.